Someone on a Claude Team or Enterprise plan who is looking for the page once labeled History will find it as Billing history after the menu change that Anthropic announced on Dec 10, 2026. A person who wants Billing or Usage looks in a section that the change added to the Organization settings menu, and that section is named Spend.